Does a script that uses an SDK to call Claude Models on Google Cloud (Anthropic managed) have to wait for someone to click **Continue** on a Google approval page? It doesn't, since that approval has no bearing on API and SDK calls from your own code. The page in question is the Google consent screen, which is limited to the Claude Console and isn't shown to anyone who signs in with Workforce Identity Federation.